Residents of a multilingual city ask a municipal services portal about permits and trash pickup. Its developer has two lookups to build: a careful search across official notices, and quick suggestions that appear while a resident types. Anthropic offers no embedding model, so she is looking at Voyage AI by MongoDB, whose latest generation has three general-purpose text embedding models.

`voyage-4-large` delivers the best general-purpose and multilingual retrieval quality, which suits the notices. `voyage-4-lite` is optimized for latency and cost, matching the frequent suggestions. Between them sits `voyage-4`, which balances quality and efficiency.

The limits are identical across the three: a context length of 32,000 tokens, and vectors of 1024 dimensions by default, with 256, 512, or 2048 also available. With the `voyageai` Python package, the model name makes the selection:

```python
import voyageai

vo = voyageai.Client()
result = vo.embed(["Parking permit renewal"], model="voyage-4-large", input_type="document")
```